**Checking browser compatibility from a Client View app**

To find out from inside an application whether the user's browser is compatible with the Zoom Meeting SDK for Web, ask the SDK for its system requirements and inspect the browser information it returns. In Client View, which is one of the SDK's two views, the property to inspect is `requirements.browserInfo`, and the method that produces the object is `checkSystemRequirements()` on `ZoomMtg`. The Zoom plugin for Claude documents this check in its browser-support reference.

```javascript
const requirements = ZoomMtg.checkSystemRequirements();
console.log('Browser compatible:', requirements.browserInfo);
```